Mei builds dashboards for a small fund, and her PDF parser scrambles the tables in earnings statements. She wants each sales figure beside the same quarter of the prior year, with the difference included.

The Claude Cookbook recipe "Using Haiku as a sub-agent" (Python) converts such PDFs to base64-encoded PNG images, because table-heavy PDFs are hard to parse traditionally, and passes the images to Claude Haiku 5.5 (`claude-haiku-5-5`) for extraction. In the recipe's sample output, Claude Haiku 5.5 returned Apple's net sales as Markdown tables comparing the current quarter with the prior-year quarter, with dollar-change and percent-change columns:

```
| Segment | Q3 FY2023 (Jul 1, 2023) | Q3 FY2022 (Jun 25, 2022) | $ Change | % Change |
|---|---|---|---|---|
| **Europe** | $20,205 million | $19,287 million | $918 million | 4.8% |
```

Year-to-date figures came in separate tables, covering nine months for Q3 FY2023 and six months for Q2 FY2023, so Mei should keep those apart from the single-quarter rows.